# Tutorial: a multi-turn Rust loop that keeps its compaction blocks

This program sends several follow-up questions to Claude Opus 5.6 with compaction enabled. Compaction is a beta feature, configured as a context management edit, and a reply can contain compaction blocks that must stay in the conversation history.

```rust
use anthropic::types::beta::messages::{
    BetaCompact20260112Edit, BetaContextManagementConfig, BetaMessageParam, MessageCreateParams,
};

let mut params = MessageCreateParams::new(
    "claude-opus-5-6",
    [BetaMessageParam::user("Help me outline a novel.")],
    16000,
)
.add_beta("compact-2026-01-12")
.context_management(BetaContextManagementConfig::new().add_edit(BetaCompact20260112Edit::new()));

for next in ["Expand chapter one.", "Now chapter two."] {
    let message = client.beta().messages().create(&params).await?;
    println!("{}", message.text());
    params = params.add_message(message).add_message(BetaMessageParam::user(next));
}
```

**The import.** All four types come from `anthropic::types::beta::messages`. `MessageCreateParams` carries no `Beta` prefix, which makes it easy to pull in the one from `types::messages` by mistake. The request goes to `client.beta().messages()`, which takes the beta types.

**The pair of setters.** `.context_management(...)` adds the compaction edit, and `.add_beta("compact-2026-01-12")` adds the beta header. The first does not imply the second: setting a beta field never adds its header.

**The history.** `message.text()` is used for display only. The value appended to `params` is the complete `message`, since `add_message(message)` preserves compaction blocks and a history rebuilt from the text would drop them.

A production loop also checks each reply before appending it. One that is empty, refused or cut off in a tool call should not be added.